# Inside and Outside Engineering: AI Agent Use Compared

The 2026 State of AI Agents Report from Anthropic gives figures for software development and for work beyond it. Both sets come from a late-2025 survey run with the research firm Material, whose respondents included engineering leaders, IT executives and technical decision-makers at organizations from startups to large enterprises across multiple sectors.

**Software development.** Nearly 90% of the organizations surveyed used AI to assist with coding. Anthropic called this unsurprising given the growth of agentic coding over the previous 12 months. Organizations also reported that AI agents freed up more time across the entire development lifecycle:

- Planning and ideation: 58%
- Code generation: 59%
- Documentation: 59%
- Testing: 59%
- Review: 59%

**Beyond engineering.** The report said the impact of agents extended well past software development. The highest-impact use cases outside engineering included these two:

- Data analysis and report generation: 60%
- Internal process automation: 48%

A further figure concerned intentions rather than existing use: 56% of organizations planned to implement agents for research and reporting over the next year.

**How the two sets differ.** The development figures sit within one percentage point of each other from planning through review, while the two use cases outside engineering are 12 points apart. The sets also measure different things. The lifecycle numbers concern time freed up by agents, and the 60% and 48% figures concern which use cases had the highest impact.